**Decision guide: does Followrabbit match the job?**

A team browsing the Claude plugin marketplace can compare its needs with the Followrabbit listing by asking four questions.

*Which cloud does the infrastructure run on?* The listing presents Followrabbit as a plugin for GCP (Google Cloud Platform) infrastructure. A team whose resources run on GCP falls within that stated scope, and no other cloud provider appears in the description.

*Is the goal to control spending?* Cloud cost optimization is the purpose that the listing gives for Followrabbit. It describes the plugin in terms of cost and savings on GCP.

*Does the team want to know what a change will cost?* Reviewing changes for cost impact is one of the two functions that the listing names. An engineer who modifies GCP infrastructure and wants to understand the effect on cost has the kind of question that this review addresses.

*Should savings be applied automatically?* The other named function is to auto-apply savings recommendations. The listing therefore describes a plugin that goes past reviewing and puts recommended savings into effect.

For this work the plugin relies on the followrabbit CLI, a command-line interface, meaning a tool driven by typed commands. The listing puts the two functions and the tool in a single sentence: "Review changes for cost impact and auto-apply savings recommendations using the followrabbit CLI."